**Q: I'm curious what goes over the wire when a Claude Code plugin uses an HTTP-type MCP server. How are tools found and called, and does anything carry over between requests?**

According to the plugin-dev mcp-integration reference, an HTTP (REST API) Model Context Protocol (MCP) server, configured with `"type": "http"`, follows this flow:

1. **Tool discovery:** A GET request discovers the available tools.
2. **Tool invocation:** A POST request carries the tool name and parameters.
3. **Response:** The server returns JSON with results or errors.

As for carry-over, the reference describes the type as stateless, with each request independent. It recommends HTTP for stateless interactions and token-based auth.